**The closing result of my async call carries `tool_reference` blocks and gets a 400. What are my options?**

There are two, for the Messages API error ``a `tool_result` that holds a `tool_reference` block``.

If Claude can do without the blocks, remove them from this late result (a result sent after the call's first one). Should `content` end up empty, add a short text saying how the call ended. Claude doesn't see what you removed.

If Claude might need them, make this one call ordinary: replace its first result with one final result containing only the blocks, and delete its late results. That edit invalidates the prompt cache from the first edited message on. The same option applies to a progress update with such blocks. Other calls can remain async, and the wait tool stays in `tools`.